While testing a video-captioning agent, a developer notices that one tool run can read scratch files left by a different tool run. He had expected each call to be walled off from the others and asks whether the platform has failed.

It has not. His agent runs on Claude Managed Agents (beta) in a self-hosted sandbox, the environment on his own infrastructure where tool calls execute. Anthropic's security boundary ends at that sandbox. Anthropic secures what it runs: session and work queue integrity, multitenant isolation and agent-context minimization. Separating individual tool executions from each other inside the sandbox is entirely the developer's job.

If the captioning tools must not see each other's files, he has to build that separation himself. Tools run with whatever permissions his process has, so he should apply least privilege to the process user and mount only the directories that the tools require.